**What do I actually have to decide when setting up Claude Enterprise for a company?**

The Claude Academy course "Deploying Claude Enterprise with Confidence" organizes a rollout around five decisions:

1. Structure & Identity
2. Access
3. Governance
4. Spend
5. Visibility

These are the configuration decisions that shape how Claude works for your organization. All five are organization-wide settings, and they take Owner-level access in your Claude Enterprise organization. The course has you choose among the options for each decision, weigh what it would cost to change your mind later, and write down the result and its owner in a work-along companion, a document you fill in lesson by lesson that becomes your rollout plan.